`guest_policy` is the Claude Tag setting that determines what Claude does while a Slack guest is present. Changing it has a side effect. On a channel, the change can end Claude's running sessions in that channel. On a workspace, it can end running sessions in the channels that inherit the policy. The Claude Tag API that makes these changes is in beta for Claude Enterprise organizations only.